A developer at a translation-memory tool for publishers has copied the customer's ID three times, compared it character by character, and still gets "not found" when asking the Claude API for that customer's application link.

When creating an enrollment link for an end customer's zero data retention (ZDR) application returns a `404` and the user profile ID is right, the ID is no longer the thing to examine. Two setup items need checking. One is whether the vendor's admin accepted the Platform Zero Data Retention terms in the Verification Portal; the Enterprise Frontier Safeguards terms don't replace them. The other is whether the organization creating the link is set to **Customer use** in the portal. If both are in order, a short wait may resolve it, since access can take a few minutes. An error that continues goes to the vendor's Anthropic account team.